Hannes has defined a request struct for his Rust MCP (Model Context Protocol) tool, but he is unsure how to write the method signature so that the client's state code ends up in a local variable.

The `rmcp` crate supplies a wrapper named `Parameters`, which unwraps the arguments a client sends to a tool. The method destructures it in the argument list and returns `Result<CallToolResult, ErrorData>`:

```rust
async fn get_alerts(
    &self,
    Parameters(MCPAlertRequest { state }): Parameters<MCPAlertRequest>,
) -> Result<CallToolResult, ErrorData> {
    let state = state.to_uppercase();
    // ...
}
```

The pattern on the left of the colon opens both the wrapper and `MCPAlertRequest`, the struct with a `state: String` field, so `state` is usable on the first line of the body. `CallToolResult` is the tool's outcome and `ErrorData` is the error type. Hannes imports the wrapper from `rmcp::handler::server::wrapper::Parameters`.